A list of pending code changes doesn't have to wait until you have time for it. You can set the changes running now, turn to something else, and do the review afterward, grouping similar items into one batch if that is convenient. In Claude Code, this start-now, review-later pattern belongs to cloud sessions, which run remotely against GitHub repositories instead of on your machine as a local session does.